**Q: Which events fire in the Zoom Windows Meeting SDK when somebody asks to start captions, and when that ask is approved?**

There are two, both on `IClosedCaptionControllerEvent`, the caption event interface of the Zoom Meeting SDK for Windows. `onStartCaptionsRequestReceived` is called when someone requests to start captions, and it receives a pointer to an `ICCRequestHandler`, named `handler`. `onStartCaptionsRequestApproved` is called when a caption request is approved, and it has no parameters at all. The example listener class in the Windows captions guide of the Zoom plugin, a partner-built Claude plugin in Anthropic's knowledge-work-plugins repository, declares the pair as follows:

```cpp
virtual void onStartCaptionsRequestReceived(
    ZOOMSDK::ICCRequestHandler* handler
) override;

virtual void onStartCaptionsRequestApproved() override;
```